Sorting permissions into "per workspace" and "whole account" is this week's chore for the infrastructure engineer at a drone-survey firm, whose report generator runs on Claude Platform on AWS. She has reached the permissions that govern where monitoring data gets exported.

Those are the telemetry destination IAM actions, nine in total, under the `aws-external-anthropic` prefix. The name shows the scope. The seven containing `Account` are account-scoped:

```text
CreateAccountTelemetryDestination
GetAccountTelemetryDestination
ListAccountTelemetryDestinations
UpdateAccountTelemetryDestination
DeleteAccountTelemetryDestination
TestAccountTelemetryDestination
ListAccountTelemetryDestinationWorkspaces
```

A workspace ARN on any of these seven has no effect, so they need `Resource: "*"`. The last one stays account-scoped even though its name mentions workspaces. The other two, `AddTelemetryDestinationWorkspace` and `RemoveTelemetryDestinationWorkspace`, apply to the workspace named in the route, and only on a destination whose **Workspaces** option is **Selected**.